**Which beta header turns on automatic retry with another model?**

*I heard Claude can hand a refused request to a second model on the server. I need the header value, and I thought only Opus had it.*

The feature is server-side fallback, and its beta header is `server-side-fallback-2026-07-01`. It has beta status on the Claude API and on Claude Models on Google Cloud (Anthropic managed).

Support goes beyond Opus, to ten models:

- Opus: `claude-opus-5`, `claude-opus-5-5`, `claude-opus-5-6`
- Sonnet: `claude-sonnet-5-5`, `claude-sonnet-5-6`
- Fable: `claude-fable-5`, `claude-fable-5-1`, `claude-fable-5-2`
- Mythos: `claude-mythos-5-1`, `claude-mythos-5-2`

After you enable it, a `fallback_message` entry in `usage.iterations` tells you that a fallback model ran.